Each entry in anthropics/claude-code-playground, the Anthropic DevRel team's GitHub collection of Claude Code setups, skills and demos, is self-contained. A user opens the entry's folder and follows the "Run it" section of the README found there. Nothing is installed or configured at the repository root.